Which claude.ai projects cost the most in a month? One total per project answers that, and a Claude Enterprise organization gets it by trimming a Usage and Cost Analytics API request that groups by both project and project tag (beta) down to this Python argument:

```python
group_by=["claude_project_id"]
```

Totals per cost code come from the opposite trim: remove `claude_project_id` and keep `tags.claude_project[cost_code]`, with your own tag key in place of `cost_code`. Seeing only one project's rows, or only one code's rows, calls for adding a project or project tag filter.